The `aud` claim of a Claude Platform OAuth (beta) client assertion, the JWT that authenticates an app to `auth.claude.com`, holds exactly one audience. Its value is the app's own **Expected audience**, shown on the app's **Client authentication** tab. It is neither the client ID nor the full URL of the endpoint being called. For an app whose configured audience is `https://auth.claude.com`, the payload includes:

```json
{
  "aud": "https://auth.claude.com"
}
```